An organization with the HIPAA configuration applied sees different Remote Control error text depending on its Claude Code version. Remote Control lets a user continue a local session from claude.ai/code or the Claude mobile app. On v2.1.267 and later, the block reads "Remote Control is disabled by your organization's policy". Releases older than v2.1.267 displayed "Remote Control isn't available for your organization due to its compliance policy" for that case.